The `event_deltas[]` opt-in on a Claude Managed Agents (beta) stream produces previews of assistant text, limited to the thread that the connection is reading. On the session-level stream that thread is the primary thread, and a child thread's previews are never cross-posted there. Three kinds of content get no preview at all: tool use, tool results, and MCP results. Watching a subagent's text during generation takes a connection to that subagent's own thread stream, `GET /v1/sessions/{session_id}/threads/{thread_id}/stream`.